A team lead reviews a colleague's plan to try a stranger's MCP server on a work laptop. The colleague argues that it's safe because the client's background process is protected by a secret.

That reasoning mixes up two things. With the experimental `mcpdo` client from `@modelcontextprotocol/inspector`, connections are held by a daemon, and the daemon's token controls who can command that daemon. It puts no limit on what a server can do. A stdio server, launched by a local command such as `mcpdo connect node build/index.js`, runs with the user's full privileges. To contain one that isn't fully trusted, the stdio command itself should be a container, such as a `docker run` command.

A server reached over HTTP or SSE, as in `mcpdo connect https://example.com/mcp`, is different. It runs no local code, so it needs no process isolation.